# Incident note: `@skills-dir` plugins stopped loading in Claude Code

**What users saw.** After an administrator deployed new managed settings, Claude Code no longer loaded `@skills-dir` plugins, the ones that come from `~/.claude/skills/` or from a project's `.claude/skills/` directory.

**What had changed.** The deployment introduced `strictKnownMarketplaces`, the managed-only array of source objects that restricts where users can add marketplaces and install plugins from. Until then the key was unset, its default, and users could add any marketplace. Once set, Claude Code checks it on marketplace add and on plugin install, update, refresh, and auto-update.

**Cause.** Any `strictKnownMarketplaces` allowlist turns off `@skills-dir` loading from both locations. This includes an empty array, which additionally blocks every marketplace source, even the official Anthropic marketplace.

**Fix.** `skills-dir` is one of the eight source types the allowlist accepts, next to `github`, `git`, `url`, `file`, `directory`, `hostPattern`, and `pathPattern`. Most of those match exactly, the two pattern types use a regex, and `github` permits an owner wildcard. The `skills-dir` entry has no fields of its own:

```json
{
  "strictKnownMarketplaces": [
    { "source": "github", "repo": "acme-corp/approved-plugins" },
    { "source": "skills-dir" }
  ]
}
```

A second condition applies: the `strictPluginOnlyCustomization` setting must stay unset for these plugins to keep loading.

**Limits of the entry.** `{ "source": "skills-dir" }` means something only in `strictKnownMarketplaces`, where it allows these plugins, and in `blockedMarketplaces`, where it blocks them.